**Getting daily, hourly or per-minute cost**

A Claude API cost report can be split into days, hours or minutes rather than one total for the range. Each returned row then covers a single bucket for a single combination of dimensions that had usage, and its `starting_at` and `ending_at` fields mark where the bucket begins and ends. The split is requested with `1d`, `1h` or `1m` in `time_bucket_width` on Get Cost By Dimension. Such a request must include `ending_at`, and buckets count against the page's `limit`. The endpoint is in beta and unavailable to organizations with HIPAA readiness enabled.

```http
GET /v1/organizations/analytics/cost?starting_at=2026-09-01T00:00:00Z&ending_at=2026-09-03T00:00:00Z&time_bucket_width=1h&limit=100
anthropic-beta: analytics-usage-cost-2026-08-24
```